Labeling a request in a Claude API Message Batch lets its result be matched to it later. The PHP SDK accepts two ways of writing the array key for that label at creation time: a form ending in uppercase `ID`, and a snake_case form. Those keys are `customID` and `custom_id`. A third spelling, `customId`, does not work.

```php
$batch = $client->messages->batches->create(requests: [
    ['custom_id' => 'req-1', 'params' => [...]], // 'customID' also works
]);
```